**Coworker insists a Linked billing app is frozen after setup: no edits, no removal. True?**

No, your coworker is mistaken. With Linked billing in Claude Platform OAuth, a developer can change an app and can also delete it. Two other actions are available: adding test users to the app and publishing it. In total, you can add test users, publish, change, or delete.

One caveat applies to all four actions. Claude Platform OAuth is a Beta Service, which is prerelease software provided under your agreement with Anthropic, such as the Commercial Terms of Service, and the Service Specific Terms. Endpoints, parameters, and behavior can change while the beta lasts, and the service might not be suitable for production use.